For two meetings now, a team building a podcast-summary service on the Claude API has argued over whether its scoring is too harsh. Nobody has executed the test suite lately, and nobody can point to an output file.

The argument should wait. Before auditing an eval (a set of cases, the harness that runs them and the grader that scores them) in any depth, run it once end-to-end on a handful of cases, or find a recent results file. A surprising number of eval-quality discussions turn out to be about code that does not currently run. The team picks a few episodes and sends them through the whole path, from model call to score. If that fails, repairing it comes first. If it works, the audit of cases, harness, metrics, grader and signal can begin.